How many people in a Claude Enterprise organization use Cowork can be tracked day by day over three horizons: the day itself, a rolling 7 days and a rolling 30 days. Calling Get Activity Summaries (`GET /v1/organizations/analytics/summaries`) in the Claude API with a `read:analytics` key supplies all three numbers in every entry of `data`. The single-day figure is `cowork_daily_active_user_count`, the 7-day figure is `cowork_weekly_active_user_count`, and the 30-day figure is `cowork_monthly_active_user_count`.